**Q: I just joined a team and keep hunting for internal docs. We have the Atlassian MCP plugin in Claude Code. Which of its skills should I reach for?**

Use `/search-company-knowledge`, the Atlassian MCP skill that queries your organization's internal documentation. Atlassian MCP is a plugin listed in the Claude marketplace that connects Claude Code to Atlassian Cloud products, including Jira, Confluence and Compass, and searching across your organization's knowledge base is one of the things it does. After connecting your Atlassian Cloud account, you can also ask in ordinary words, as in the listing's example "Search our Confluence for documentation about the authentication system". The plugin respects your existing Jira and Confluence permissions.